An application deployed to several clouds needs to know which mid-conversation tool beta has the wider reach. Defining a tool inside a message (`inline-tools-2026-09-15`) is documented for Microsoft Foundry, Claude Models on Google Cloud (Anthropic managed), Claude Platform on AWS and the Claude API. Changing tools by reference is documented for all of those, and it adds Google Cloud Vertex AI and Claude in Amazon Bedrock (`bedrock-mantle`). The broader of the two is therefore the beta `mid-conversation-tool-changes-2026-07-01`.